**Keeping Claude Code plugin commands outside `commands/`**

Two situations call for more than the default `commands/` folder: command files stored in another location, and a short command that should have no Markdown file of its own. One manifest setting covers both by accepting a single path, an array of paths, or an object in which each command name points to a `source` file or holds inline `content`. Once it is present, Claude Code no longer scans `commands/`. The setting is the `commands` key of `.claude-plugin/plugin.json`, and plugins outside those two situations do not need it.